**How to script trigger tests for an Agent Skill with Claude Code**

Testing whether an Agent Skill's description triggers means running labeled queries repeatedly, since the same query might invoke the skill on one run and not the next. Twenty queries at 3 runs each come to 60 invocations, which is worth scripting. This Bash script uses Claude Code and `jq`. It reads a JSON array of objects with `query` and `should_trigger` fields.

```bash
#!/bin/bash
QUERIES_FILE="${1:?Usage: $0 <queries.json>}"
SKILL_NAME="my-skill"
RUNS=3

check_triggered() {
  local query="$1"
  claude -p "$query" --output-format json 2>/dev/null \
 | jq -e --arg skill "$SKILL_NAME" \
      'any(.messages[].content[]; .type == "tool_use" and .name == "Skill" and .input.skill == $skill)' \
      > /dev/null 2>&1
}

count=$(jq length "$QUERIES_FILE")
for i in $(seq 0 $((count - 1))); do
  query=$(jq -r ".[$i].query" "$QUERIES_FILE")
  should_trigger=$(jq -r ".[$i].should_trigger" "$QUERIES_FILE")
  triggers=0

  for run in $(seq 1 $RUNS); do
    check_triggered "$query" && triggers=$((triggers + 1))
  done

  jq -n \
    --arg query "$query" \
    --argjson should_trigger "$should_trigger" \
    --argjson triggers "$triggers" \
    --argjson runs "$RUNS" \
    '{query: $query, should_trigger: $should_trigger, triggers: $triggers, runs: $runs, trigger_rate: ($triggers / $runs)}'
done | jq -s '.'
```

1. Set `SKILL_NAME` to your skill's name. The `check_triggered` function searches Claude Code's JSON output for a `Skill` tool call naming it, and should return 0 if the skill was invoked and 1 otherwise. Another agent client needs its own detection logic in its place.
2. Shuffle your queries randomly and split them into `train_queries.json` (for guiding edits) and `validation_queries.json` (for checking that edits generalize). Give both a proportional mix of should-trigger and should-not-trigger queries, and keep the split fixed across iterations.
3. Run the script against each file separately.
4. Compare each `trigger_rate`, the fraction of runs that invoked the skill, with a threshold such as 0.5. Should-trigger queries pass above it, and should-not-trigger queries pass below it.

If your client supports it, stop a run as soon as the agent has consulted the skill or begun working without it. That can significantly cut time and cost.